# Choosing an Official MCP Extension for Authorization, UI, Long Jobs or Skills

When an MCP (Model Context Protocol) project needs something beyond the core protocol, an extension may already define it. Extensions are optional additions to the specification for modular, specialized or experimental functionality. The official ones are kept in the Model Context Protocol GitHub organization, in repositories whose names begin with `ext-`, and related extensions can share a repository even when their lifecycle stages (Experimental, Beta or Stable) differ.

**One machine must authenticate to another.** OAuth Client Credentials brings the OAuth 2.0 client credentials flow for machine-to-machine authentication. It is Stable and lives in `modelcontextprotocol/ext-auth`, the repository for authorization mechanisms that supplement the core specification.

**An enterprise environment requires centralized access control.** Enterprise-Managed Authorization provides a framework for this. It is also Stable and also in `modelcontextprotocol/ext-auth`.

**A server should show a chart, form or video player in the chat.** MCP Apps lets MCP servers display interactive UI elements inline within conversations in conversational MCP clients. It is Stable, in `modelcontextprotocol/ext-apps`.

**An operation runs for a long time.** MCP Tasks, in `modelcontextprotocol/ext-tasks`, offers asynchronous task execution with polling, mid-flight input and durable handles. It is Beta, and its intended destination is the core specification.

**A server should supply Agent Skills.** Skills over MCP, in `modelcontextprotocol/ext-skills`, lets clients discover workflow instructions and read supporting files through MCP resources. It is Beta too, but it hasn't yet stated whether it is headed for Stable or Core.

Of these five, the two authorization extensions and MCP Apps are Stable, while MCP Tasks and Skills over MCP are still in Beta.